**We've got links inside our Zoom virtual agent view on iOS. Some should stay in the app and some should go out to the browser. What does the Zoom plugin suggest?**

The iOS JS bridge patterns in the virtual-agent skill of the partner-built Zoom plugin, in Anthropic's knowledge-work-plugins repository, include a URL handling policy with three routes. Trusted in-app routes are allowed to load with `WKNavigationActionPolicyAllow`. Where your policy is to use the system browser, the URL is opened with `UIApplication.openURL`. A third, optional route is an in-app browser, and `SFSafariViewController` is given as one example of it. For your case, the links you trust to stay inside the app take the first route, and those meant for the browser take the second.